A language-tutoring app written in C# serves many learners, and its developer wants each call to Claude to carry a reference to the learner it is made for. Her first plan was a home-made identifier pasted into the message text.

Claude Platform has user profiles for this, and the Anthropic C# SDK exposes them on the client. `client.UserProfiles.Create(...)` makes a profile, `client.UserProfiles.Retrieve(id)` fetches one by its id, and `client.UserProfiles.List()` lists them. The id that comes back from creation goes into the `UserProfileID` property of `MessageCreateParams`.

User profiles are non-beta, so the request uses `client.Messages.*` and the types in `Anthropic.Models.Messages`.

```csharp
var message = await client.Messages.Create(new MessageCreateParams
{
    Model = "claude-opus-5-6",
    MaxTokens = 1024,
    UserProfileID = profileId, // id of the created profile
    Messages = [ new UserMessageParam { Content = "Quiz me on Spanish verbs." } ],
});
```